Three dance studios signed up early for a class-description writer and agreed to pay for their Claude usage. The developer now builds background renewal and finds nothing to renew with for those three. The plan is to disconnect them and start over.

Disconnecting isn't necessary. In Linked billing on Claude Platform (Claude Platform OAuth is a Beta Service), a refresh token, the credential that obtains new access tokens, has two requirements. The **Offline access** setting must be on for your app, and the customer must have approved:

```
billing:attribution offline_access
```

A customer who approved without `offline_access` gets a refresh token by approving again. The new approval replaces their connection, the record tying their Claude organization to your user profile, with no unlink step. The developer turns on Offline access, then asks each studio to approve again with both scopes.